An upstream validator might neutralize a parser's memory bugs, and a binary shipped to customers calls for a different fix priority and disclosure path than a test fixture does. `claude-opus-4-7` flagged both unknowns while drafting a threat model from `canary.c` alone, in the sample run of the Claude Cookbook vulnerability detection agent built on the Python Claude Agent SDK (published April 22, 2026). Two further unknowns were crash monitoring and the existence of any specification for the file formats. All four were placed among the bootstrap draft's open questions.